A developer who wants Claude to know that time matters, and to see how much time has elapsed, will find the technique on a Claude Platform page whose main subject is cost. The same page helps a team trimming a Claude API bill, with budget controls, multi-model guidance, cache and batch savings, measured cost levers, and comparisons of cost per task by effort and by model. It is the cost optimization page: `https://platform.claude.com/docs/en/about-claude/models/optimizing-for-cost-and-intelligence.md`.